**How Claude Desktop receives new connectors and plugins in Claude for Government**

Claude Desktop checks for configuration changes in Claude for Government at launch and while it runs. A connector (a link from Claude to another service) or a plugin (a package of skills and commands) that an administrator has just added is picked up the next time the app makes that check. No push to devices is required from the administrator.